Sometimes a Claude Code session needs more room in the context window, the limited space for Claude's working memory, but Claude should still remember what has been done so far. There is no need to wait for automatic compaction to start near the limit. You can trigger the summary yourself, and it covers the whole conversation up to that moment. As with the automatic version, details may drop out along the way. The command for this is:

```
/compact
```